Three opinions on one patch, one agent definition. A lead agent in Claude Managed Agents (beta) achieves that by rostering a single reviewer once and running it in multiple context-isolated threads. To tell the lead that this is intended, the reviewer says so in the text the lead reads when delegating. An example value, as passed to the Python SDK's `client.beta.agents.create`:

```python
description="Read-only reviewer for race conditions, deadlocks, lost updates, and retry/idempotency bugs. Give it the changed file paths and the invariants that must hold; it reports findings with file:line evidence. Spawn several on the same change for independent reviews."
```

The closing sentence of that `description` is the part that invites repeated spawns.